**Decision guide: how may a supplier bid appear in a quote?**

This guide covers the Claude for Manufacturing plugin, where the `supplier-quote-request` skill compares supplier bids and the `quote-build` skill uses the outcome. It applies to sourcing events triggered by a quote.

**Is there a selection record for the bid?** A selection record is written only when the buyer states a decision after the comparison was on screen and names a supplier on it. The skill's own recommendation is not a decision, and neither is a remark such as "go ahead."

- *No record exists.* The bid does not count as a sourced line. Should the estimator want to use it before the buyer has decided, the citation reads "a supplier quote, not awarded".
- *A record exists.* The awarded bid goes to `quote-build` as a sourced outside-processing line.

**What does a sourced line contain?** The skill's sample line, a black oxide process awarded to Example Finishing, sets out these items:

- the RFQ line and the process
- the supplier, with vendor ID, approval status and single-source flag
- unit price and currency for each quantity break
- the bid reference and the date received
- tooling
- lead time, measured from a named event
- the date until which the bid is valid
- the person who awarded it, and when

**Who is reading the document?** A sourced line names the supplier and lists its prices, but those two details do not leave the plant's internal paperwork. On the customer quote, the only price carried is that of the finished part. In the sample, the customer would see neither the name Example Finishing nor its unit prices of 3.10 USD at 50 and 2.20 USD at 200.